**Claude Desktop on 3P: providers and billing**

Claude Desktop on third-party (3P) mode routes model inference through whichever provider the customer configures. Seven choices exist: Google Cloud's Agent Platform, Amazon Bedrock, Microsoft Foundry, Claude Platform on AWS, Claude Models on Google Cloud (Anthropic managed), a compatible gateway, or the Anthropic API directly. The configured provider bills the inference usage, which is subject to the customer's agreement with that provider. With Claude Platform on AWS and Claude Models on Google Cloud (Anthropic managed), AWS or Google Cloud bills the usage while Anthropic's Commercial Terms of Service govern the conversations.